Dependency upgrades at a concert-ticketing company are handled by a coding agent, and its owner wants price and success rate side by side before choosing a setup.

Anthropic ran that comparison on Claude Managed Agents from October 21 to 23, 2026, using 134 internal repository tasks graded by hidden tests. Effort trades intelligence for cost within one model, and subagents are agents the lead model delegates to.

| Setup | Passed | Cost per attempt |
| --- | --- | --- |
| Claude Opus 5.5 alone, `medium` (its default) | 72.1% | $4.78 USD |
| Plus Claude Haiku 5.5 subagents at `medium`, no added prompt | 68.8% | $3.35 USD |
| Same subagents, 113-word delegation prompt | 67.9% | $3.27 USD |
| Claude Opus 5.5 alone, `low` | 63.0% | $1.84 USD |

Every cheaper setup passed fewer attempts. Costs are list-price token costs with 5-minute prompt caching and exclude session runtime.